**If the account setup email is on a public provider, can a second recipient still get the BAA record?**

No. On Claude Models on Google Cloud (Anthropic managed), a second address can't be added when the account setup address uses a public email provider.

Otherwise, one more address is allowed. It has to be in the same domain as the account setup address, and it has to be entered before accepting Anthropic's Business Associate Agreement (BAA).

The record of acceptance is emailed to the address entered during account setup. There is an exception: if any workspace has a customer-managed encryption key, Anthropic might not send the email, so download the BAA from the **HIPAA compliance** card after accepting.